An OpenAPI specification can be produced from source code alone, without starting the application, by analyzing the code statically. Frameworks in six languages are covered: Python, Java, JavaScript, C#, Go and Ruby. Comparing specs with a diff then reveals breaking API changes. Both abilities belong to API Discovery, a core skill of the NightVision plugin in the Claude plugin marketplace.